Expired sign-in handling for third-party inference providers and connectors was improved in Claude Desktop v1.17377.1 (2026-06-30), as a change for third-party (3P) deployments. A sign-in prompt appeared whichever credential type had expired. Connector authentication errors were shown in Settings and inline in chat, with a Reconnect action. Background Code sessions also stayed signed in across a credential refresh.